**Q: I've run SSO for plenty of other tools. With Claude, what can realistically lock out every administrator at once?**

Three examples apply to Team plans, Enterprise plans and Claude Console organizations that use single sign-on (SSO):

- **An expired credential:** the Identity Provider's X.509 signing certificate (SAML) or client secret (OpenID Connect) lapses. With **Require SSO** on, every sign-in option routes through SSO, so no one can get in to update it.
- **An Identity Provider (IdP) change.**
- **A group mapping that removed your administrators.** Group mappings assign roles or seat tiers from IdP group membership.

Note the credential's expiry date and rotate it ahead of time. Should all Owners and Admins end up locked out, contact Anthropic Support from an Owner's or Primary Owner's email address.